**Timeout messages for `navigate`**

`navigate` is one of the member tools in the Claude API's browser use toolset (`browser_toolset_20260801`), run by your application's own browser automation. If it times out, the text in the `is_error: true` result is what Claude reads in order to adapt. Compare two possible messages:

```text
Error: Navigation to https://example.com/status timed out after 30 seconds. The page may be unavailable.
```

```text
Error: navigation failed
```

The first supplies the address, the wait, and a likely cause. The second leaves Claude with nothing to act on.